A tooling engineer working on the Anthropic SDK for Ruby types out, by hand, a list of variant names so that his new code can loop over them. The same names already exist in the repository's generated code. If a new one were added there and left out of his list, his code would misbehave. He wonders whether a reviewer would object.

According to `REVIEW.md` in anthropics/anthropic-sdk-ruby, the reviewer should report it as Important. The item covers a hand-written list of fields, variants or names that generated code also carries, where a missed member would cause a bug, and where there is no tripwire test, meaning a test that trips when the list misses a member. All the conditions hold for his list, so he adds such a test to the pull request.